The subpoena-triage skill in the litigation-legal plugin of Anthropic's claude-for-legal repository saves its results in an `inbound/[slug]/` folder. It writes the triage to `triage.md` and copies or links the original subpoena next to it as `incoming.[ext]`:

```
~/.claude/plugins/config/claude-for-legal/litigation-legal/inbound/[slug]/triage.md
~/.claude/plugins/config/claude-for-legal/litigation-legal/inbound/[slug]/incoming.[ext]
```

The bracketed parts are placeholders for the slug and for the subpoena file's extension.